# Design note: how web tool limits layer in multiagent Claude Managed Agents sessions

A multiagent session in Claude Managed Agents has a coordinator and a roster of agents, and work runs in threads. Any of these agents can configure `web_search` and `web_fetch`, so a thread may have several configurations on the path leading to it. Domain lists and the other settings resolve in different ways.

**Domain lists all apply together.** A roster agent is subject to its own lists, the lists of each agent that called it, and whatever lists the coordinator currently has. The `allowed_domains` lists intersect, so a host must be permitted by all of them. The `blocked_domains` lists form a union, so one block anywhere on the path is enough. A roster agent can therefore tighten web access and has no means of loosening it.

**Disjoint allow-lists disable the tool in practice.** When the allow-lists have nothing in common, the web tool is not removed. It stays available, its description tells the model about the situation, and each call fails with `url_not_allowed`. Design every roster agent's allow-list to sit within the coordinator's.

**Two settings use precedence instead.** `max_content_tokens` (the cap on fetched text for `web_fetch`) and `user_location` (the approximate location for `web_search`) are never merged. One value is chosen in this order:

1. the agent's own value
2. the value of its caller
3. the coordinator's value

A roster entry written as `{"type": "self"}` follows the coordinator.

**The outcome grader sits outside this scheme.** It runs with neither `web_search` nor `web_fetch`, so no allow-list gives it web access.